Ten seconds is how long a Claude Code turn waits for a raise of `tool.list` before continuing with whatever tool-pool answer already stood. A hook from a person's plugin that crashes the worker or exceeds its budget gets skipped, yet it can still slow the answer, and it can do so on every raise. The consequence is that, until a first answer has landed, tools the organization removes through its guarding mod are not removed on that turn. That mod, sec-default, does answer in the end, since it runs outside the worker.